When a Zoom App, a web application running inside the Zoom client, needs the full Zoom API with its users, meetings and recordings, the calls go to the REST API by way of the app's backend. That route works only with OAuth tokens. In the Zoom Apps architecture guide from the Zoom plugin in anthropics/knowledge-work-plugins, it is the server-side layer, one of three data access layers alongside the contextual and header layers.